**Finding the saved results for summary indexing plus re-ranking**

After testing summary indexing together with Claude re-ranking, the detailed results end up in a CSV named `evaluation_results_detailed_level_three.csv`. Two companions are saved with it, the JSON file `evaluation_results_level_three.json` and the image `evaluation_results_level_three.png`. The `level_three` part of each name points to where they come from: the Level 3 evaluation in the Claude Cookbook's Retrieval Augmented Generation (RAG) guide from July 2024, in which Level 3 is the third and most advanced pipeline.